**Q: How does an MCP client say it supports both elicitation modes?**

It lists both modes inside the `elicitation` capability during initialization. Under the Model Context Protocol proposal SEP-1036 (2025-07-22), the declaration looks like this:

```json
{
  "capabilities": {
    "elicitation": {
      "form": {},
      "url": {}
    }
  }
}
```

Here `form` is the in-band mode for structured data, and `url` is the out-of-band mode that sends the user to an external URL. Two rules apply. A client that supports elicitation MUST declare the `elicitation` capability during initialization, and a client that declares it MUST support at least one mode, `form` or `url`. Supporting both is not required. SEP-1036 has Final status as a historical record, so the current MCP specification is the authority on these requirements.